"How to control costs and show ROI for Claude Code on Google Cloud" is an on-demand webinar on claude.com whose learning topics include data accuracy. It covers keeping cost and access data accurate at the infrastructure level. The stated aim is that "the numbers you're reporting reflect what's happening across every developer's session." Roy Arsan of Anthropic and Ivan Nardini of Google Cloud are the featured speakers.